AI Fluency for pK-12 Train the Trainer, a Claude Academy course, came out of a partnership between two organizations: Anthropic and the American Federation of Teachers (AFT). Anthropic is a frontier AI safety company and the maker of Claude. The AFT is a union of professionals in education, healthcare, and public service. The course describes itself as built by educators, for educators.